Loading a skill into the session container of a Claude Managed Agents agent involves choosing between two kinds of skill. An Anthropic skill is described with `BetaManagedAgentsAnthropicSkillParams`, and a custom skill is described with `BetaManagedAgentsCustomSkillParams`. In the beta Agents API, both forms fall under a single union type for skills to load, which is named `BetaManagedAgentsSkillParams`.